Access to self-hosted Claude Managed Agents, the product that includes the beta workload authorization grants feature, comes by one of two routes. You can request it by contacting your Anthropic account team. If you belong to a Claude Console organization that has access already, sign in to the Claude Console at https://platform.claude.com and switch to that organization.